**`allowClaudeInChromeWithManagedMcp` managed setting**

`allowClaudeInChromeWithManagedMcp` is a managed setting, meaning it belongs to admin policy, that Claude Code added in version 2.1.282 on September 24, 2026. It lets `claude --chrome` run alongside an exclusive `managed-mcp.json`. In that same release, the error displayed when Chrome is blocked was updated so that it named this setting.